The survey behind Anthropic's 2026 State of AI Agents Report, conducted with the research firm Material in late 2025, drew its respondents from people in technical leadership. They included engineering leaders, IT executives and technical decision-makers. Their organizations ranged in size from startups to large enterprises and operated across multiple sectors, so the sample was not limited to one industry or one scale of company.